`"thinking.type.enabled"` and `"thinking.type.disabled"` are the names that appear in two Claude Opus 5.5 errors. `thinking: {type: "disabled"}` returns 400 `"thinking.type.disabled" is not supported for this model. ...`, and `{type: "enabled", budget_tokens: N}` returns the `"thinking.type.enabled"` version, at every effort level. Claude Opus 5.6 and Claude Sonnet 5.6 reject both forms as well, including on Amazon Bedrock. Send no `thinking` parameter and reduce `output_config.effort`:

```json
{
  "model": "claude-opus-5-5",
  "output_config": {"effort": "low"}
}
```